# Case Study: Cutting Token Use on Long Manuals with Web Fetch Dynamic Filtering

A team answers questions about equipment manuals through the Messages API on the Claude API, using the Python SDK. Its first build paired `claude-haiku-4-5-20251001` with `web_fetch_20250910`, the basic web fetch version, and long manuals consumed many tokens.

The remedy is dynamic filtering: Claude writes and runs code that trims fetched content before it enters the context window, keeping the relevant parts and discarding the rest. Token consumption falls while response quality is maintained.

**The model had to change.** Dynamic filtering needs a Claude 4.6 or later model, or Claude Mythos Preview. Six 4-series models support web fetch. `claude-opus-4-8`, `claude-opus-4-7`, `claude-opus-4-6` and `claude-sonnet-4-6` meet the 4.6 threshold; `claude-opus-4-5-20251101` and `claude-haiku-4-5-20251001` do not.

**The tool version had to change too.** `web_fetch_20260209` provides filtering only, `web_fetch_20260309` provides filtering and cache bypass, and the latest, `web_fetch_20260318`, adds response inclusion control for agentic workflows. The team wanted filtering alone:

```python
import anthropic

client = anthropic.Anthropic()

response = client.messages.create(
    model="claude-sonnet-4-6",
    max_tokens=4096,
    messages=[
        {
            "role": "user",
            "content": "Fetch https://example.com/pump-manual and list the maintenance intervals.",
        }
    ],
    tools=[{"type": "web_fetch_20260209", "name": "web_fetch"}],
)
print(response)
```

**The trade-off.** Web fetch is eligible for Zero Data Retention (ZDR), with restrictions on Covered Models. Because they use dynamic filtering, however, `web_fetch_20260209` and later versions are not eligible for Legacy ZDR or EFS ZDR by default. The workaround, `"allowed_callers": ["direct"]` on the tool, turns dynamic filtering off, so setting it would give up the token savings that motivated this change.